Claude Artifacts are available on every Claude plan, including Free, according to Anthropic's changelog entry of September 16, 2026. The three templates announced in that entry have narrower availability: Design for designs, Slides for presentation decks, and Docs for documents are in beta on paid plans only. A Free user therefore has Artifacts but not those three templates.